To make certain that one specific set of AWS credentials signs requests to Claude Platform on AWS, the Anthropic-operated service using SigV4 authentication, pass it to the client's constructor. Explicit arguments win over everything else, so exporting different keys in the shell has no effect on a client built that way. When the constructor receives no credentials, the next place the client looks is the environment: `AWS_ACCESS_KEY_ID`, `AWS_SECRET_ACCESS_KEY` and `AWS_SESSION_TOKEN`.